An admin of a Claude Enterprise organization with SCIM provisioning may find that a member's role or seat tier can't be changed by hand. That happens when the values are enforced from identity provider groups, a rule that covers existing members as well as new ones. The setting responsible is group mappings. Turning it on starts a sync that refreshes the whole list of members and groups, and manual assignment returns only when group mappings are disabled.